**If I turn on server-side checking for my custom tool, I assume disallowed calls simply never execute and my handler can stay as is?**

Your handler still has a job to do. In Claude Managed Agents (beta), setting a custom tool's `permission_policy` to `{"type": "auto"}` makes the server check each call to that tool:

```json
{
  "type": "custom",
  "name": "get_weather",
  "description": "Get current weather for a location",
  "input_schema": {
    "type": "object",
    "properties": {
      "location": {"type": "string", "description": "City name"}
    },
    "required": ["location"]
  },
  "permission_policy": {"type": "auto"}
}
```

Custom tools are executed by your code rather than by Claude, so your code should run only the calls that are allowed. The field is named `permissionPolicy` in the Java and PHP SDKs and `PermissionPolicy` in C# and Go.